**I thought passing the container ID was optional. Why does the Claude API reject my request when I send back a tool result without it?**

It becomes mandatory while a programmatic tool call is pending. In programmatic tool calling, Claude's code runs in a code execution container and pauses when it calls your tool. The request that continues that paused call must include the container ID, and the API rejects it otherwise.

Take the `id` from the `container` object on the paused response, the one with `stop_reason: "tool_use"`, and send it with your result. In the Python SDK, pass it as `container="container_xyz789"` to `client.messages.create(...)`, using your own ID. When no programmatic call is waiting, omitting the ID simply gets you a new container.